**Q: How do I send a prompt to the claude-cookbooks research agent once it's running on Modal?**

Send a POST to `$MODAL_URL/sessions/{session_id}/messages` with two headers, `Authorization: Bearer $MODAL_TOKEN` and `Content-Type: application/json`, and a JSON body containing a `prompt` field. Here `$MODAL_URL` and `$MODAL_TOKEN` hold the `url:` and `token:` values printed by the deploy script, `modal_app.py`. The example in Anthropic's claude-cookbooks repository uses `curl -N -X POST` with the session ID `demo-1`:

```bash
curl -N -X POST "$MODAL_URL/sessions/demo-1/messages" \
  -H "Authorization: Bearer $MODAL_TOKEN" \
  -H 'Content-Type: application/json' \
  -d '{"prompt":"What are the latest AI agent trends?"}'
```

The server resumes the session if it exists and creates it otherwise.